**Q: Where on disk does regulatory-legal keep matter data?**

The regulatory-legal plugin from Anthropic's claude-for-legal repository keeps it all under one folder, `~/.claude/plugins/config/claude-for-legal/regulatory-legal/`. The practice-level profile sits at the top of that folder:

```
~/.claude/plugins/config/claude-for-legal/regulatory-legal/CLAUDE.md
```

Beside that file is a `matters/` directory. Each open matter, meaning one client engagement, has its own folder at `matters/<slug>/`, where the slug is the matter's short name. Closed matters are kept at `matters/_archived/<slug>/`, where they are readable but not active. A matter named `zenith-renewal` would therefore be found at `matters/zenith-renewal/` while open and at `matters/_archived/zenith-renewal/` after it is closed.